While a library-catalog agent is checking for duplicate records, a librarian approves merging. The app must tell Claude now, and the developer first tried slipping the note between the tool call and its result.

On a Claude model that accepts system messages, an operator's `role: "system"` message follows the tool results. The `assistant` turn with its thinking and `tool_use` comes first, then the `user` message with the matching `tool_result`:

```json
[
  { "role": "assistant", "content": [
    { "type": "thinking", "thinking": "", "signature": "..." },
    { "type": "tool_use", "id": "toolu_01", "name": "find_duplicates", "input": { "shelf": "B" } }
  ] },
  { "role": "user", "content": [
    { "type": "tool_result", "tool_use_id": "toolu_01", "content": "14 pairs found" }
  ] },
  { "role": "system", "content": "Merging is approved. You can merge records." }
]
```

Breaking the Claude API's placement rules returns a 400 error. With preserved thinking, leave the message in place afterwards; deleting or rewording it invalidates later thinking.